Administrator status in Claude Platform OAuth (beta) belongs to any member of a Claude organization, an organization account with Anthropic, who has the Admin role or the Billing role. Either role is enough. The definition is local to Claude Platform OAuth, and the same limit holds for the meanings it gives to user profile, connection, and identity provider, which shouldn't be assumed to carry over to other contexts.